The cap of 50% of weekly usage limits on Fable models stays at 50% on eligible paid Claude plans, and no other usage limit grows, even when a subscriber claims back spent usage in the Claude Fable 5.2 launch offers. More work becomes possible only because consumed usage is returned, which opens room beneath the same ceilings until the limits next reset. Restoring usage without raising any limit is how a Fable limit reset operates, whether it was spent on Fable 5.2, Fable 5.1, or Fable 5.